**Q: I came across "Cucumber Studio MCP" in the Claude plugin marketplace. What is it, exactly?**

Cucumber Studio MCP is a server that implements the Model Context Protocol (MCP) and integrates with the Cucumber Studio API. Its purpose is to give large language models (LLMs) access to Cucumber Studio's testing platform. The listing in the Claude plugin marketplace summarizes it as an "MCP server for Cucumber Studio API integration - access test scenarios, action words, and execution data". The server exposes that access as a set of named tools, and each tool name starts with the prefix `cucumberstudio_`, as in `cucumberstudio_list_projects`.